The reflection that closes the Description-Discernment loop lesson in the Claude Academy course "AI Fluency: Framework Foundations" comes after the project with Claude has been carried out. Learners consider what patterns appeared in the types of descriptions that led to the best outcomes. They ask whether Description or Discernment required more effort from them, and why. They also compare the actual execution with their initial plan and note the adjustments made along the way.